**Q: If I mark the newest turn with `cache_control` on every request, doesn't the Claude API have to start from scratch each time? The prompt is longer now, so I figured the old cache entry is useless.**

The older entry stays useful. In multi-turn prompt caching on the Claude API, earlier breakpoints (positions that were marked with `cache_control`) remain valid read points. Appending a turn adds bytes after the previous breakpoint and leaves the prefix up to it unchanged, so the new request can read that prefix from the cache.

Keep marking the last content block of the latest turn, shown here in pseudocode:

```
messages[-1].content[-1].cache_control = {"type": "ephemeral"}
```

Cache hits then accrue incrementally as the conversation grows, with each request reusing the conversation that came before it.